A production planner has already shared the shop's shift calendar and a handful of templates with Claude, and he dreads being asked to retype everything those files contain while he sets up the Claude for Manufacturing plugin.

The plugin's `onboarding` skill has a rule against that, stated as "Hand-hold, don't interrogate." It tells Claude to do three things. Before asking anything in a step, Claude says what the step is for. Before asking what the plant cannot hand over, Claude reads what the plant can hand over. And when a document already answers a question, Claude turns that question into "confirm or correct" and names the file that the value came from. The planner's job for most of those items becomes checking a value against a file he recognises. The production-day boundary is still asked directly, whatever a shift calendar says.